**Catching up across Slack channels**

When important messages and unread mentions are spread over several Slack channels, Slack's AI can prioritize them and give the user a concise overview of the priority discussions. Streamlining work is the purpose that Anthropic's Slack case study gives for this capability, which Claude models enhance. Its name in the case study is AI-Generated Recaps.